**Choosing a reviewing model for a grant-writing helper**

A nonprofit's grant-writing helper on the Claude Messages API lets Claude consult another model about budget narratives through the advisor tool. The developer is adding a slow funder-database search as an async tool and wants to know whether the consulting setup can stay as it is.

The advisor tool is supported with async tools, on one condition. The advisor's `model` must itself support async tools if the request has any of these:

- the wait tool, which Claude calls to wait on a running call
- a running result, sent while a call is in progress
- a late result, delivered afterward

Otherwise the request returns a 400 error. The wait tool alone is enough to trigger the rule, before any search has started. The developer confirms that the advisor's `model` supports async tools, or switches it to one that does.